**Investigating an attestation after the fact. Besides a name, does the Activity Feed give me network details and a trustworthy time?**

For a Security posture activity with `"action": "attested"` like the one below, the Compliance API puts the person who attested in the `actor` object:

```json
"actor": {
  "type": "user_actor",
  "email_address": "priya@example.com",
  "user_id": "user_01WxYzAbCdEfGhJkMnPqRsTu",
  "ip_address": "192.0.2.34",
  "user_agent": "Mozilla/5.0..."
}
```

The type `user_actor` comes with `user_id` and `email_address` to identify the person, plus `ip_address` and `user_agent` for the network and client details you asked about. The activity's top-level `created_at`, `2026-10-20T15:04:00.220114Z` in this example, is the moment they attested, meaning when they recorded their statement about the security control.